A timeline view for a fitness studio chain should show each region's current Claude settings beside its recent activity. The developer grouped both feeds by a field with the same name, and every region now appears twice, each card half empty.

The two fields share a name but not a format. In the Compliance API's effective organization settings response (`GET /v1/compliance/organizations/{org_uuid}/settings`), the top-level `organization_id` is the bare UUID:

```json
{
  "type": "effective_organization_settings",
  "organization_id": "91012d09-e48b-438e-a489-1bebfd8fa6f9"
}
```

That value equals `uuid` in the organizations list from `GET /v1/compliance/organizations`, so settings join directly to organization names through it. Activity Feed, chat, and project records carry `organization_id` in the `org_`-prefixed form instead, and comparing the two strings never matches. The developer keeps both identifiers for each region in a lookup table and groups the timeline through that table.